Everything at Mei's company runs on Kubernetes. She wants to host Claude apps gateway there, but the permission steps she read create two roles for a container service her team doesn't use. She is unsure whether she has to write the policies from scratch.

She can keep them. Claude apps gateway, the private endpoint that carries Claude Code sessions to Amazon Bedrock, has an Amazon EKS track in Anthropic's AWS example. That track reuses both policy documents on an IRSA role (IAM Roles for Service Accounts) instead of the ECS task role and execution role:

- The Bedrock invoke policy allows `bedrock:InvokeModel`, `bedrock:InvokeModelWithResponseStream` and `bedrock:CountTokens`.
- The secrets-read policy allows `secretsmanager:GetSecretValue` and `secretsmanager:DescribeSecret` on the gateway's three secrets.

With `auth: {}` on the Bedrock upstream in `gateway.yaml`, the gateway authenticates from that IRSA role through the AWS default credential chain. Mei should treat the setup as a working example, not a supported production deployment.